**Do the Claude SDKs handle the computer use loop for me?**

*I'm building desktop automation in TypeScript, and I'd really rather not hand-write the part that runs Claude's clicks, sends results back, and repeats. Is there anything built in?*

Yes. Anthropic's Python and TypeScript SDKs include a computer toolset class, in beta, for `computer_toolset_20260801`. That toolset is the version of the computer use tool that gives Claude member tools such as `screenshot`, `left_click`, and `type`.

You have two starting points: take a partner's driver, or write your own driver in Python or TypeScript. In both cases the SDK runs the loop, and it also runs the approval callback that you pass in. Handling the tool calls yourself is still possible, but the SDK toolset is the recommended place to start.